**`/plugin install <git address>` and `Marketplace "<name>" not found`**

In a Claude Code session, `/plugin install` given a git address such as `owner/repo` can fail with `Marketplace "<name>" not found`. A marketplace is a catalog that Claude Code installs plugins from. To fix the failure, type the command while Claude is idle, and leave any username out of an `https://` address.

```text
/plugin install owner/repo
```

Versions of Claude Code before v2.1.337 showed this message even when you typed the command.